A developer can shorten the wait in a Claude API application without spending any more money and still end up with different answers from the model. Price and answer quality are separate questions: the bill settles the first, and only an evaluation on the actual workload settles the second. The phrase used for such a change is "adds no cost", and it covers the money side alone. Stretching it into "free" or "safe" is a known failure mode in latency optimization, since those words promise something about answers that nobody has yet checked.